Claude Platform on AWS can hold the user profiles for requests sent through Amazon Bedrock or Vertex AI. A user profile registers one end customer so that Claude requests can be attributed to that customer. For these two platforms, an organization on Claude Platform on AWS and a Claude API organization are both valid places to create profiles. Microsoft Foundry doesn't get that choice: its profiles are created in a Claude API organization. None of Bedrock, Vertex AI or Foundry has the `/v1/user_profiles` endpoints itself.